The bash tool definition adds input tokens to a Claude API request: 325 tokens on Claude 4.7 and later models and on Claude Mythos Preview, and 244 tokens on Claude 4.6 and earlier models. This amount is in addition to the per-model tool use system prompt, which applies whenever any tool is present. Further tokens are consumed by command outputs (stdout and stderr), error messages and large file contents.